Inspecting the create response of a Claude Managed Agents (beta) session will not reveal the opening message that was passed in `initial_events`, since those creation-time events are not echoed back. The message is found in the session's event list. Iterate over the events, keep those whose type is `user.message`, and read their `text` blocks. In Python the method is `client.beta.sessions.events.list`, called with the session's ID (on Amazon Bedrock, most such samples require changes):

```python
for event in client.beta.sessions.events.list(seeded_session.id):
    if event.type == "user.message":
        for block in event.content:
            if block.type == "text":
                print(f"Seeded event: {block.text}")
```